**Q: In the Claude Academy CLI chatbot, I assumed the MCP client opens and edits the documents itself. Is that how the work is split?**

No, document work belongs to the server. The CLI chatbot in Claude Academy's course "Building with the Claude API" has two main components built on the Model Context Protocol (MCP). The MCP client handles user interactions, meaning your side of the conversation. A custom MCP server manages document operations, and its tools are what reach the documents. Communication between the two components runs both ways. To place a piece of work, ask whether it concerns the person at the chat prompt, which is the client's job, or the documents, which are the server's job.